A startup is building a tool for building inspectors that takes photos from a site visit plus hundreds of pages of local code and writes a report. The developer has been chopping documents into small pieces and captioning photos by hand, unsure what a model can accept at once.

Claude Opus 5.6 (`claude-opus-5-6`) takes both text and images as input and produces text, so the photos can go in directly. Its context window is 1M tokens, which leaves room for long documents, and its max output is 128K tokens on the synchronous Messages API. Comparative latency, measured relative to the current Claude lineup, is Moderate.

The reliable knowledge cutoff and the training data cutoff of Claude Opus 5.6 are both October 2026. Building rules adopted after that month should be supplied in the prompt.